"Quick Probes" is a step in the UI Toolkit runbook of the partner-built Zoom plugin for Claude, kept in the anthropics/knowledge-work-plugins repository. It lists three things to confirm in a Zoom UI Toolkit app. First, the token endpoint returns a JSON token. Second, `joinSession` succeeds and session events fire. Third, closing the session cleans up the container without errors.